**Why markdown? I wanted Word.**

Speed. The /pre-meeting skill in Anthropic's Claude for Financial Advisors plugin treats markdown as the first-pass deliverable because the heavier formats are materially slower, so Claude creates a .docx or .pdf, via the docx skill, only when you ask. In the converted file, each research-platform article's title stays a link to its `source_url`, just as in the markdown. Before generating it, Claude confirms what the document should cover: the latest analysis only, or everything in the session. That question is asked once, and only where the scope is really ambiguous.